A trailing `server_tool_use` block, the content block for a call to a server-side tool such as web search or code execution, serves as the resume signal after a Claude API response stops with `pause_turn`. When the paused response is appended as an assistant message and the request is sent again, the API detects that block and resumes automatically. Do not follow it with an extra user message like "Continue." In Python, this one append is all that `messages` needs before the next request:

```python
messages.append({"role": "assistant", "content": response.content})
```